**Worked example: planning notes and a CRM softphone for Zoom Contact Center**

Suppose a support team brings a developer two requests. Agents want notes that stay with the engagement they were written for, and they want the Contact Center softphone inside the company's CRM. The partner-built Zoom plugin in Anthropic's knowledge-work-plugins repository has a contact-center scenario for each request.

**Request one: notes.** The developer follows the agent notes app scenario, whose goal is notes that follow engagement context switching. The plan starts with a `config` call on the Zoom Apps SDK that includes engagement capabilities. Next the app loads `getEngagementContext` along with `getEngagementStatus`. For storage, the key is `engagementId`, the identifier of an engagement, so notes for two engagements sit under two keys.

**Request two: the softphone.** Here the developer turns to the Smart Embed CRM integration scenario, which embeds the softphone with screen-pop and contact lookup. The CRM page loads the Smart Embed iframe. The developer's code then handles postMessage events, with handling planned for:

- `zcc-init-config-request`
- search
- resize
- engagement events

Contact lookup is covered by returning contact search results, and the code also routes the screen-pop in the CRM.

**A final check.** The Smart Embed scenario's last step is to keep feature flags aligned with the Smart Embed version path, so the developer adds that item to the plan.

The two pieces rest on different mechanisms. The notes app works through the Zoom Apps SDK, while the softphone integration works through an iframe and postMessage events.